**Q: My Messages API app edits earlier conversation turns before resending them. How can I track down which edits break Claude's `thinking` blocks?**

Use the preserved thinking migration in the `claude-api` skill, the open-source Agent Skill that ships with Claude Code and supplies Claude API reference material. Run this subcommand:

```text
/claude-api preserved-thinking-migration
```

It targets edits to conversation history that invalidate `thinking` blocks, the blocks that carry Claude's thinking in a conversation. The work has three parts: finding the history edits that cause invalidation, measuring them, and fixing them. It is a separate subcommand from `/claude-api migrate`, which gives general step-by-step guidance for moving to a newer Claude model.